Testing a CLAUDE.md file's claims against real code involves confirming that the files it mentions exist, verifying what it says about the architecture, and running its documented commands. That last check allows either a real run or a mental walk-through ("mentally or actually"). Together the three checks make up the cross-reference step, which follows the complete read of the file in the assessment process of the claude-md-improver skill from the CLAUDE.md Management plugin.